An image over the pixel limit has to be decoded before Claude Code can downscale it for the API, and two named file types can block that step. A JPEG saved in CMYK is something Claude Code cannot decode; converting it to RGB and saving as PNG or JPEG solves it. An animated WebP with an undecodable first frame is solved by exporting just that first frame to PNG or JPEG. Either file, when oversized, produces an `Unable to resize image` error that names the cause and the limit, such as 2000x2000px.